**I remember two catches for Resumable Messages on Bedrock, one about Converse and one about GovCloud. Do both hit both Bedrock offerings?**

Only the GovCloud one is stated for both. Resumable Messages, the beta that lets Claude finish a long response in a later request using a resumption token, aren't available in AWS GovCloud on either Amazon Bedrock or Amazon Bedrock (bedrock-runtime).

The Converse catch is noted for Amazon Bedrock (bedrock-runtime). There, the feature works through InvokeModel only, not Converse. So bedrock-runtime carries two conditions, InvokeModel and no AWS GovCloud, while the one condition noted for Amazon Bedrock is the AWS GovCloud exclusion.